Omar maintains a restaurant booking service and is trying the Python tutorial client that deploys a branch while the agent drafts a release note. He expected the program to finish with `Session idle: end_turn`. One run exited with a different word after `Session idle:`, and he suspects a bug in the loop.

The loop is working as written. This client for async tools in Claude Managed Agents (beta, header `managed-agents-2026-04-01`) runs a custom tool in the background and treats idle events this way:

```python
case "session.status_idle":
    if event.stop_reason.type != "requires_action":
        print(f"Session idle: {event.stop_reason.type}")
        break
```

Only `requires_action`, which means that a call waits on the client, keeps it reading. Any other stop reason is printed and ends the loop, so the last line can name something besides `end_turn`. To interpret such a line, Omar should read the Managed Agents documentation on how a thread goes idle after a stop.